Two investigators share an office. One is testing an injected medicine and the other a wearable pump, and both ask how to describe what participants will receive in the protocol's opening summary. The NIH/FDA clinical trial protocol template, which ships with the clinical-trial-protocol skill in Anthropic's anthropics/healthcare repository, gives them different instructions.

The field is Description of Study Intervention in the Synopsis, Section 1.1. The template uses "study intervention" for the drug, biologic or device under study. For a drug or biologic, the description includes the dose and the route of administration, so the first investigator states how much is given and that it is injected.

For a device, the template asks for a description of each important component, ingredient and property, along with the principle of operation. The second investigator covers those for the pump and explains how it works.